During his first week as an intern, Arjun notices that Claude Code formats database migrations exactly the way his team likes, although he never told it how. On other tasks it gives no sign of knowing those rules. He wants to understand where the knowledge comes from and why it appears only some of the time.

His team may well be using skills, which are guidance written down once in a place that Claude Code reads automatically when a request matches. That matching would explain why the rules show up for migrations and not for unrelated tasks. The Claude Academy course "Introduction to agent skills" addresses his questions directly: it explains what skills are, where they live, and how Claude Code matches them to requests. By the end, Arjun should be able to explain all three points himself.